**Q: My agent forgets everything between runs. Does the Claude API have something like a notebook it can write in and come back to?**

Yes. The Claude API has a memory tool, whose tool type is `memory_20250818`. It works as structured note-taking: the agent writes notes to persistent external storage, a directory called `/memories`, and reads them back later. Because the notes live outside the context window (the tokens the model sees in a request), the agent can track progress across tasks and sessions without keeping everything in active context.

In the Claude Cookbook context engineering tutorial (March 20, 2026), a research agent saved a comparison of four organisms to `/memories/aging_model_organisms_comparison.md`, and a later session built on that file. Each read and write is a tool call, so memory adds some overhead.